While testing a new settings service for the Claude for Office add-in, a network engineer named Adaeze sees requests arrive with no credentials at all. Her service is reachable only from the company's internal network, and she wonders whether something is broken.

Nothing is broken. The add-in attaches an `Authorization` header to its call to the bootstrap endpoint (the admin-hosted handler that returns per-user JSON) only when the manifest sets `entra_sso=1`. Without that setting, the header is absent and the request is anonymous from the add-in's side.

According to the bootstrap command of the `claude-for-msft-365-install` plugin, that arrangement is fine if the endpoint sits behind network isolation, mTLS, or another auth layer that the add-in doesn't see. Adaeze's network isolation meets that condition. If she wanted the user's Entra token on each request instead, she would set `entra_sso=1` and validate the token herself.